**Q: How can I see which credentials are attached to one of our Claude Tag Bundles through the API?**

Call the List Bundle Credentials endpoint, a beta organization endpoint for Claude Tag in the Claude API. It is a GET request that takes the Bundle's identifier in the path:

```
GET /v1/organizations/claude_tag/bundles/{bundle_id}/credentials
```

Replace `{bundle_id}` with the ID of the Bundle you want to inspect, which starts with `capp_`. The response lists the credentials held by that Bundle, one page at a time, with the most recently created first. Secrets are left out of the listing, so you get a view of which credentials exist on the Bundle and none of their secret values.